**Q: My understanding is that the Clinical Trial Forecast skill doesn't delete minor modelling stages when it shortens a report, but rolls them together. Is that correct?**

A: That is correct. In Anthropic's anthropics/life-sciences repository, the skill's `condense_part.md` prompt makes this the second cutting step. Claude is told to take every stage or subsection that moves the estimate by less than about 2 percentage points ("~2 pp") and merge them into one short subsection called "Stages that are not drivers". That subsection holds 3 to 5 bullets in total. Each stage gets one sentence giving its value and its swing, so a low-impact stage is still recorded, in far fewer words.